**Q: My instinct is to ask our retail teams what frustrates them before pitching any AI at all. Does Anthropic agree with that order?**

A: Yes. Anthropic's Enterprise AI Transformation Guide for Retail argues that the most successful AI transformations begin with deep listening rather than technology evangelism. Starting from teams' frustrations, it says, builds trust and ensures the AI strategy addresses real needs.

The guide gives two examples. Category managers become advocates when they see AI initiatives target the manual spreadsheet work that keeps them from strategic assortment planning. Customer service representatives who see AI handling repetitive order status inquiries champion tools that let them focus on complex customer issues. Among the questions the guide suggests asking: which processes feel broken, and where do manual processes slow time-to-market?